**The example report of the review-reputation skill**

Anthropic's knowledge-work-plugins GitHub repository contains a small-business plugin, and one of its skills is review-reputation. The skill's file `reference/examples/example-report.md` is a worked example written for a sample business, Okonkwo Mechanical. Its owner, Ray Okonkwo, asks: "What are people saying about us? Our Google rating dropped and I don't know why." The file shows how the skill answers him.

The report has six parts, in this order. A headline rating for a 90-day window (Apr 28 to Jul 27, 2026) is set against the prior 90 days. Sources pulled, themes, reviews needing a response and quiet customers follow, and the last part is titled "Do these three things this week."

The sources part records how complete each source is. The Google export that Ray downloaded is complete for the window. Yelp, read from the web, is marked partial, because the public page paginates and older reviews were not readable.

A theme is a recurring subject in customer feedback. Each one carries a count of signals and verbatim quotes tagged with source and date, plus the star rating when the quote is a review. Okonkwo Mechanical has three themes: parts waits with no updates (11 signals), scheduling double-bookings (6) and consistent praise for the techs (9). Because the positive theme stands beside the negative ones, the report can conclude that the rating drop "is not about the work" and that every low review in the window concerns waiting or scheduling.

Each of the three closing actions cites evidence from the report. Ray is told to call Dana R., the highest-value quiet customer; to order parts before the tech leaves, backed by eleven signals across three sources; and to confirm every job the day before, backed by six scheduling signals.